**Q: I'm moving my Claude app to a newer model to cut costs, and I have an eval. Should I measure anything before I start paying for model and effort combinations?**

Yes, run a round-0 diagnostic first. In an eval-driven cost search, each candidate configuration is a cell in a grid, with Claude model tiers as rows and effort levels (low to high) as columns. Before that grid spends anything, read three signals about your workload:

1. **Output-token share:** how much of the token use is output.
2. **Turns per task:** whether tasks are single-shot or multi-turn.
3. **Effort sensitivity:** whether changing the effort level changes the results.

Together they suggest which part of the grid holds the cheapest acceptable configuration, so you can budget your eval repeats there.